A crossword-hint service runs several agents on different Claude models and keeps a config flag for each one that says whether live typing is allowed. The developer wants to set those flags from a definite list instead of trial and error.

Live typing in Claude Managed Agents comes from event deltas, a beta feature (header `managed-agents-2026-04-01`) enabled with `event_deltas[]` on a stream connection. These models support it:

- `claude-fable-5-2`, `claude-fable-5-1`, `claude-fable-5`
- `claude-mythos-5-2`, `claude-mythos-5-1`, `claude-mythos-5`, `claude-mythos-preview`
- `claude-opus-5-6`, `claude-opus-5-5`, `claude-opus-5`, `claude-opus-4-8`, `claude-opus-4-7`, `claude-opus-4-6`, `claude-opus-4-5-20251101`
- `claude-sonnet-5-6`, `claude-sonnet-5-5`, `claude-sonnet-5`, `claude-sonnet-4-6`
- `claude-haiku-5-5`, `claude-haiku-4-5-20251001`

An agent on `claude-haiku-4-5-20251001` and one on `claude-opus-5-6` can both have the flag on. Two entries carry a date suffix, so the config should copy the identifiers exactly as listed.